Two former colleagues, Devon and Priya, each create a Claude Console organization for their own startups on the same afternoon. Priya mentions that the form asked for her company's tax number. Devon saw no such box and suspects that his browser failed to load part of the page.

The difference can come from their locations. During Claude Console sign-up, the option to enter a tax or VAT ID depends on where the organization is located. The field shows up only after the address information has been entered, and only if that address is eligible for tax purposes. Devon should check that he filled in his address first. If he did and the field still did not appear, the explanation may simply be that his address is not eligible.